Cleaning up after a closed account, the developer of a wedding-planning assistant wants one call that removes the couple's name and tags from Claude Platform. She assumes the same call will also clear the seating charts they uploaded.

The call is the user profile delete. A user profile is the record, with a `uprof_` ID, created for each end customer. `DELETE /v1/user_profiles/{id}` removes it together with the details the developer supplied, including `name`, `external_user_details` and `metadata`. In the Python SDK:

```python
client = anthropic.Anthropic()

deleted = client.user_profiles.delete(profile_id)

print(deleted.id)
```

Her assumption about the seating charts is wrong. Workspaces and the data stored in them, such as files and message batch results, survive the delete. Anthropic's trust and safety records about that user profile ID also remain. The delete itself can't be undone.